**Q: I do billing for a small practice. What is the ICD-10-CM Coding Skill in Anthropic's healthcare repo, and could it take over from our coder?**

No, it isn't a replacement for your coder. The ICD-10-CM Coding Skill lives at `skills/icd10-cm` in the Claude for Healthcare plugin, in the anthropics/healthcare GitHub repository. It reads clinical notes and extracts billable ICD-10-CM diagnosis codes from them the way a professional coder builds a claim.

The skill's README is explicit about the limits of that role. The skill assists coding workflows, but it does not replace certified coder review, and final claim responsibility remains with the billing provider. Your practice would still have a certified coder review the codes it produces.